**Q: Were the Sim Francisco builders Berkeley students? I also heard one of them has a company connected to it.**

Both points are right. Tanmayi Priya Dasari and Tejas Prabhune, who took second place at the Claude Opus 4.8 Build Day hackathon in June 2026, are electrical engineering and computer science majors at UC Berkeley. They met through the Machine Learning club on campus. Prabhune is building a post-training company, and Sim Francisco, a model of San Francisco made of synthetic residents, doubles as a test for it. The question he is working out there is whether simulated personas can stay consistent enough to train models on long-horizon tasks.